Priya runs IT for a logistics company on a Claude Enterprise account. Her head of engineering asks whether two Claude Code features can be handed to particular kinds of staff, depending on the job each person holds, and she wants to know if the admin tools allow that.

They do. Anthropic's claude.com changelog announced that "Enterprise custom roles now cover cloud sessions and Remote Control." According to that entry, Owners can control access to Claude Code cloud sessions and to Remote Control by role. The update applies to the Enterprise account type and is filed under IT and admins.

For Priya, this means access to the two features follows the custom roles in her organization. An Owner edits a custom role in admin settings and sets the two permissions there, and that role then determines who has them.